**Q: Since `inference_geo` can change on every Claude API call, I assume workspace geo is just as flexible and I can revisit it next quarter?**

The two settings behave very differently. Inference geo controls where model inference runs and can vary per request. Workspace geo controls where data is stored at rest and where endpoint processing, such as image transcoding and code execution, takes place. It is fixed when the Claude Platform workspace is created and can't be changed afterward.

For now there's little to decide, because `"us"` is the only workspace geo available. Setting a workspace geo always means creating a new workspace in the Claude Console. An existing workspace keeps the value it was created with.